`ant apply` belongs to the setup that Anthropic recommends for Claude Managed Agents: agents and environments are defined as version-controlled files, and this `ant` CLI command syncs them. In that arrangement the CLI owns the control plane, which covers creating and updating those resources. Application code, for example a PHP service using the Anthropic SDK, owns the data plane, which covers running sessions with the stored agent ID through `$client->beta->sessions->create`. Creating agents in code remains available for cases where provisioning must be programmatic.